**Works for the admin, fails for the deployed role**

An engineer tests a meeting-notes app against Claude Platform on AWS, the Anthropic-operated platform reached through an AWS account. With her administrator access, calls succeed. After deployment under a hand-written IAM policy listing only `aws-external-anthropic` actions, they return a 403 `permission_error`.

The difference lies in two AWS STS actions that every caller needs: `sts:GetWebIdentityToken` and `sts:TagGetWebIdentityToken`. Administrator access already includes them. So do three AWS managed policies: `AnthropicFullAccess`, `AnthropicLimitedAccess` and `AnthropicReadOnlyAccess`. A custom policy must grant both actions itself, and hers did not.

She can attach one of those three managed policies if its other permissions suit the app. Alternatively, she can keep the custom policy and allow both STS actions on `"Resource": "*"`. The tagging action, for example, is granted this way:

```json
{
  "Effect": "Allow",
  "Action": ["sts:TagGetWebIdentityToken"],
  "Resource": "*"
}
```